A Ruby developer who wants a Claude API response delivered piece by piece, instead of all at once at the end, needs a streaming call. The request keeps its familiar contents: a model name, a token limit and a list of messages. What changes is the method that receives them, which in the Ruby SDK is `client.messages.stream`:

```ruby
stream = client.messages.stream(
  model: :"claude-opus-5-6",
  max_tokens: 64000,
  messages: [{ role: "user", content: "Write a haiku" }]
)

stream.text.each { |text| print(text) }
```